**Questions a firewall administrator asks about Claude Enterprise MCP tunnels**

*Which inbound ports do I open for the tunnel stack?*
None. The tunnel stack, meaning the components that run an MCP tunnel in your environment, needs working DNS and outbound connections only.

*Our firewall matches on hostnames. Will the list change?*
Allow the hostnames that your deployment uses. Anthropic gives notice before it adds a hostname.

*Can we avoid a change ticket when a tunnel client hostname is added?*
If your filter accepts wildcards, yes. The pattern `*.relay.anthropic.com` can stand in for the tunnel client's two hostnames, `elm.relay.anthropic.com` and `maple.relay.anthropic.com`, so an added hostname needs no firewall edit.

*We filter by IP address. Which ranges apply?*
For the stack's connections to Anthropic, permit outbound TCP 443 to the ranges listed as inbound on Anthropic's IP addresses page. The label on that page is "inbound", but the rule that you write is an outbound one.

*Our traffic leaves through a forward proxy. Does the whole stack use it?*
No. Only the stack's connections to Anthropic go through the forward proxy, and the proxy has to allow them.

*Are our usual proxy timeouts acceptable?*
The tunnel client's connections should have no time limit and no size limit at the forward proxy. When the proxy closes one of those connections, the calls running on it end. This request applies to any forward proxy, whether or not it intercepts TLS.